**Q: I came across a company called Duvo among Anthropic's customer stories. What does it actually do?**

A: Duvo is a software startup based in EMEA (Europe, the Middle East and Africa). It builds AI agents that run procurement, supply chain, and category management processes, and its customers are multi-billion-euro retail and consumer packaged goods (CPG) companies. Anthropic's case study on Duvo says the agents work across every system that a process involves: ERPs (enterprise resource planning systems), supplier portals, spreadsheets, email, and even phone calls. The agents are built on Claude.